A delegate's scope, in Claude Enterprise smart reports, defines what that person can run reports on. It comes in three kinds: Group, Department, and Cost center. Each person can be given up to 50 values of each kind. Groups are drawn from Organization settings > Groups. Departments and cost centers are offered only if the organization's identity provider provisions members through SCIM with those attributes.